Claude Tag requests, which hand Claude a task in a workspace channel, can be written differently for certain kinds of work. For a big, complex task that needs planning, the user asks Claude to propose an outline of its plan so that both can align on an approach before it starts. For exploratory or ambiguous work, the user says that it is exploratory, gives the question and why it matters, and leaves room for Claude to propose a few directions before deciding how to execute.